Someone on the Free plan who worked in the standalone Claude Science app under the same account may be able to bring some app projects into Claude through claude.ai/move-claude-science. That doesn't unlock the feature, because only paid plans include Claude Science: Pro, Max, Ultra, Team, and Enterprise. Even a paid plan isn't a guarantee while the feature is in beta, since certain Team and Enterprise organizations are still without it. The page that shows your own availability is claude.ai/science.